**Negated and uncertain findings in clinical-note-extract: where do they go in FHIR?**

They are expressed through `Condition.verificationStatus`. The clinical-note-extract skill (Anthropic's anthropics/healthcare repository) gives each finding a `presence` value that records whether the note asserts it, denies it or only raises it as a possibility. Its optional FHIR export translates that value as follows:

| `presence` | `Condition.verificationStatus` |
|---|---|
| `absent` | `refuted` |
| `possible` | `unconfirmed` |
| `present` | `confirmed` |

A negated finding therefore becomes `refuted`, an uncertain one becomes `unconfirmed`, and one that the note affirms becomes `confirmed`.